**Saved replies on a refused open**

Reply saving is what Claude Code does when it refuses to open a stopped background session because another Claude Code process on the machine already has the conversation open. A reply you typed along with the refused attempt is kept and sent the next time that session starts. Replies prefixed with `!` or `/` are the exception and aren't saved. The behavior belongs to agent view, the research-preview screen for managing background sessions.